Reaching Claude instantly from anywhere in a computer's system is the job of a feature called quick entry, and linking Claude to local tools and files is the job of desktop extensions. Both features belong to Anthropic's Claude desktop app, which a user can also open from the dock at any time.